**Which recommended commands Claude Code runs for you**

The word `run` tells you whether a recommended command is left to you. A row like `30%  Compact before you step away · run /compact` has to be handled manually at the Claude Code prompt, since nothing happens for it automatically. A row like `40%  Switch from max to high effort · /effort high`, ending in an `/effort` command with no preceding `run`, is executed by Claude Code. This is the rule followed by the `f` fix shortcut in `/usage`, which needs v2.1.305 or later and acts on the recommendations shown on Pro, Max, Ultra, Team, and Enterprise plans.